**Getting oriented in an unfamiliar project**

A developer who has just opened someone else's repository often needs to know its purpose, its technologies, its main entry point and how its folders are organized. Those answers can come from typing plain questions such as "explain the folder structure" or "where is the main entry point?" in a terminal session started in the project directory. The developer does not have to supply context manually, because the tool reads whichever project files a question requires and analyzes them. The tool that works this way is Claude Code, started with `claude`.